During a code review, Marcus sees that a junior colleague copied a Zoom request path out of a sample workflow. He wonders whether sample code is the right place to confirm how a path is spelled.

For the Zoom plugin, a partner-built Claude plugin in the anthropics/knowledge-work-plugins repository, the rest-api skill splits these jobs. The Accounts reference, `references/accounts.md`, is meant for endpoint discovery and inventory. The skill's `examples/` folder is meant for orchestration patterns and is not the canonical source of path names. The reference is the place for paths because its methods and paths are generated from the official Zoom API Hub `paths` object.

Marcus tells his colleague to keep using `examples/` for patterns, and to verify every Zoom Accounts API path against `references/accounts.md`.